**Why MCP UI elements may be absent in Claude for Desktop**

The interface elements for the Model Context Protocol (MCP) stay out of view in Claude for Desktop until one or more servers have been configured properly. An app with no correctly defined server therefore displays none of them. Servers are defined in the app's configuration file, `claude_desktop_config.json`, as entries placed inside the key called `mcpServers`.